A public library's catalog lives in a desktop program with no programmatic interface, and a Node developer wants Claude to fix call numbers in it. She had started a hand-built dispatcher mapping Claude's requests to mouse and keyboard actions.

The Anthropic TypeScript SDK has a beta class for this: `BetaAbstractComputerToolset20260801`, the toolset for the computer use tool. She supplies a driver, the code that operates the desktop, as a subclass with one method per tool. The class and its option, result and context types are imported from `@anthropic-ai/sdk/helpers/beta/toolsets`. Her constructor hands a `BetaComputerToolsetOptions` object to `super(options)`; `Display` is her own wrapper, such as a VNC client.

```typescript
import {
  BetaAbstractComputerToolset20260801,
  type BetaComputerCursorPositionResult,
  type BetaComputerToolsetOptions,
  type BetaScreenshotResult,
  type BetaToolsetCallContext
} from "@anthropic-ai/sdk/helpers/beta/toolsets";

class CatalogDesktop extends BetaAbstractComputerToolset20260801 {
  constructor(
    private display: Display,
    options: BetaComputerToolsetOptions = {}
  ) {
    super(options);
  }
  // one method per tool goes here
}
```